A marketing operations engineer is writing an internal guide for her team. She wants the exact names of the actions Claude can call when it designs, copies, mass-produces and schedules visuals, so colleagues recognize them.

The Orshot connector, which links Claude to Orshot's template-based image, PDF and video generation, lists its tools by name. Those for rendering, templates and workflows include:

```
orshot_batch_render
orshot_batch_render_template
orshot_create_template_design
orshot_duplicate_template
orshot_create_template_folder
orshot_create_workflow
orshot_create_dynamic_url
orshot_configure_embed
```

The names line up with abilities in Orshot's listing: batch rendering personalized variations, creating studio templates, organizing templates in folders, building automation workflows, and minting signed dynamic URLs for OG images (link preview images) and embeds. For her guide, she should note that two separate batch tools exist, `orshot_batch_render` and `orshot_batch_render_template`.